**What top-level fields should my parser expect for a telemetry destination?**

*Writing a struct for the 200 response of Retrieve a Telemetry Destination on the Claude API. What keys are at the top level?*

The example 200 response for `GET /v1/organizations/telemetry_destinations/{destination_id}` (beta organization API) has eleven top-level fields:

- `id`, the destination's identifier
- `type`, with the value `"telemetry_destination"`
- `created_at` and `updated_at`, timestamps such as `"2019-12-27T18:11:19.117Z"`
- `display_name` and `endpoint_url`
- `header_names`, an array of strings
- `delivery_health`, `state`, `traces` and `workspaces`, each a nested object

Model those last four as nested types. In the example, `state` is `{"type": "enabled"}` and `workspaces` is `{"type": "all"}`, while `delivery_health` holds its own `traces` object that is distinct from the top-level `traces`.